The author of a terminal language tutor in Go wants Claude's words to appear on screen as they are produced. Her first attempt printed each raw event, which was unreadable for a learner. She needs only the newly written text.

In the Anthropic Go SDK, two nested type switches extract it from a Messages API stream. The outer switch on `event.AsAny()` selects `anthropic.ContentBlockDeltaEvent`, an event that carries a delta, meaning an increment of content. The inner switch on `eventVariant.Delta.AsAny()` selects `anthropic.TextDelta`, whose `Text` field holds the words.

```go
// params is an anthropic.MessageNewParams
stream := client.Messages.NewStreaming(ctx, params)
defer stream.Close()

for stream.Next() {
    event := stream.Current()
    switch eventVariant := event.AsAny().(type) {
    case anthropic.ContentBlockDeltaEvent:
        switch deltaVariant := eventVariant.Delta.AsAny().(type) {
        case anthropic.TextDelta:
            fmt.Print(deltaVariant.Text)
        }
    }
}
if err := stream.Err(); err != nil {
    log.Fatal(err)
}
```

Other events match neither case, so the learner sees only the tutor's text.